The `display` field on the Claude API thinking configuration offers three kinds of behavior for the period when the model is thinking. It can stream nothing readable, which can start the final text sooner. It can stream a readable summary of the thinking, which suits a chat UI. Or it can stream the short progress notes written between tool calls, where the model produces them, which suits an agent UI. Values, models and defaults are given in Anthropic's Thinking documentation.